Claude Fable 5 is "the strongest finance-first model we've tested," according to a customer quoted on Anthropic's Claude for financial services page. The customer applied that judgment to two areas, general finance and reasoning, and called the model "a notable step up." The ranking is the customer's own and covers the models that this customer had tested.